Claude for higher education is Anthropic's plan for institutions, described by the company as a comprehensive, university-wide offering. It covers an institution's students, its faculty and its staff. Anthropic says Claude helps universities and colleges advance research, support teaching and learning, and run operations and student support systems more effectively. Institutions interested in the plan are directed to contact Anthropic's Education team.